**Q: Someone on my team keeps mentioning a "model check" for Claude's preserved thinking. What is it testing?**

It is the first test that the Claude API applies when you send a `thinking` block back in a later request. The block's `signature` records which model produced it, and the check asks whether the model now reading the block is allowed to use it. The answer is yes for the producing model itself and for a fixed set of other models that read that model's blocks. Claude Fable 5.1, for instance, reads thinking from Claude Opus 5 and Claude Fable 5, while those two cannot read Claude Fable 5.1's. As of 2026-09-03, a block that fails is dropped and the request still succeeds. The prefix check, which looks for edits to earlier conversation, comes second.